**Q: A teammate told me to install "the FHIR skill" for Claude Code, and I guessed the plugin was just called `fhir`. What's the real name, and where does it come from?**

The plugin name is `fhir-developer`, not `fhir`. The FHIR Developer agent skill is distributed for Claude Code as a plugin in a marketplace named `healthcare`, and that marketplace is added from `anthropics/healthcare`. Note the two forms: you use `anthropics/healthcare` when adding the marketplace, and `healthcare` after the `@` when installing the plugin.

```
/plugin marketplace add anthropics/healthcare
/plugin install fhir-developer@healthcare
```

Add the marketplace first, then install the plugin from it.